`marketplace-considerations.md`, a reference in the command-development skill of Anthropic's plugin-dev plugin, recommends consistent branding for Claude Code slash commands that are distributed to others. Its branded template opens with a title and a line naming the plugin suite, then ends with help contacts and the plugin's name and version. The names and addresses shown are placeholders.

```markdown
# ✨ Command Name

Part of the [Plugin Name] suite

[Command functionality...]

---

**Need Help?**
- Documentation: https://docs.example.com
- Support: support@example.com
- Community: https://community.example.com

Powered by Plugin Name v2.1.0
```